**Q: Is it right that the design-handoff skill wants the reasoning behind design decisions in the spec, and not only the measurements?**

Correct. "Describe the why" is the fourth principle of the `design-handoff` skill, part of the design plugin in Anthropic's anthropics/knowledge-work-plugins repository. The skill holds that explaining the reason for a decision helps developers make good judgment calls. Its example sentence is "This collapses on mobile because users primarily use one-handed". That note gives the developer the behavior, which is collapsing on mobile, together with its motive, which is one-handed use.